On Monday morning the communications officer of a city museum has to tell his director how the museum's accounts are doing right now: how much people interact with the posts, how far the posts travel, and how many followers there are. Last month's spreadsheet is already out of date, and he wants current figures to discuss with Claude.

The Socialinsider plugin in the Claude marketplace fits this need. It pulls three kinds of data: engagement, reach and followers. The data is live, which answers his worry about stale numbers. It comes from the user's own Socialinsider account, so the museum's account is where his figures originate. Socialinsider's analytics cover Instagram, Facebook, TikTok, YouTube, LinkedIn and X. With the data pulled, he can have Claude audit the museum's profiles for the director's briefing.